A troubleshooting flowchart at a freight forwarder has one arrow out of "bare 404 `Not found`", pointing to "fix the key". A developer follows it, confirms that the key is fine, and ends up back at the start.

For the Claude Compliance API, that arrow covers the common case of a missing or wrong key in `x-api-key`. The chart needs more branches, because some requests don't use a key and one case involves a valid key:

- **Flagged message read:** send an access token for flagged messages instead of a key.
- **Claude Platform on AWS, and Claude Models on Google Cloud (Anthropic managed):** use the platform's credentials instead of a key.
- **Transparency log endpoints:** a valid key can receive `Not found` when there is no log that this key can read.

A nonexistent path returns the same body too, so a path check belongs on the chart.